Only Maven users type the main class name when they launch the Java quickstart for the Claude API. Gradle's command is two words. Both setups need JDK 25 or later.

```bash
# Gradle
gradle run

# Maven
mvn compile exec:java -Dexec.mainClass=QuickStart
```

Either way, the program draws on two packages of the Anthropic Java SDK. The request, response and model types (`MessageCreateParams`, `Message`, `Model`) are found in `com.anthropic.models.messages`, and the client, `AnthropicOkHttpClient`, is found in `com.anthropic.client.okhttp`.